**My laptop always has `GOOGLE_CLOUD_PROJECT` set for other tools. Will that accidentally send my `ant` CLI commands through Google Cloud?**

It won't. The `ant` CLI switches to Claude Models on Google Cloud (Anthropic managed) only when the project, the workspace ID, or the location is set. The generic `GOOGLE_CLOUD_PROJECT` variable doesn't count as a trigger. Neither does the base URL (`--google-cloud-base-url`), and having both still isn't enough.

When you do want the Google Cloud route, set one of the three triggers, for example with these flags:

- `--google-cloud-project`
- `--google-cloud-workspace-id`
- `--google-cloud-location`

The CLI also picks up `ANTHROPIC_GOOGLE_CLOUD_PROJECT` and `ANTHROPIC_GOOGLE_CLOUD_WORKSPACE_ID`. Update `ant` to the latest version, since a version without support for this offering ignores the `ANTHROPIC_GOOGLE_CLOUD_*` variables.